**Missing search results and failed page fetches**

A market-news digest uses an agent to look up articles. After the developer restricted the sandbox network to his own backend, the agent started getting errors on article pages, and searches omitted the publishers he expected. He had assumed the web tools were unaffected.

In Claude Managed Agents (beta), `web_search` and `web_fetch` run on Anthropic's servers, but a cloud environment with `limited` networking still applies its `allowed_hosts` list to them. The two tools react differently to a host the list does not match. `web_fetch` hands the agent an error result, while `web_search` leaves that host's results out.

The fix is to add the publishers' hosts to `allowed_hosts`. That change has a side effect: any host added for the sake of these tools becomes reachable from the sandbox too.